**Q: We run Claude for Excel through Amazon Bedrock. I was planning to pull usage from the Claude Enterprise Analytics API and costs from the admin console CSVs. Will that work?**

No, neither tool applies to your deployment. The Claude Enterprise Analytics API and the CSV exports from the admin console's usage analytics dashboard are for users who sign in directly with their Claude accounts.

When Claude for M365 (Claude for Excel, PowerPoint, Word, and Outlook) connects through a third-party platform, usage and spend are tracked through your cloud provider's billing console and your gateway's logging. This holds for Amazon Bedrock, Google Cloud Vertex AI, Microsoft Foundry, and an LLM gateway. In your case, plan your reporting around your cloud provider's billing console, plus gateway logs if your requests pass through an LLM gateway.